**Share and Publish to org for a single skill**

**Share** and **Publish to org** are the controls for giving one custom skill to other people on Claude's Team and Enterprise plans. Open the skill from your skills at claude.ai/customize/skills/yours to find them. They are the same controls a plugin has, and they work like sharing a plugin with specific people and publishing a plugin to your organization. Recipients should be able to read what the skill does, so keep its instructions and scripts plain enough to review.